Months spent teaching an AI how one works build up context that a person could lose by trying a different assistant. Anthropic's position is that wanting something new shouldn't make that context vanish. Its stated aim is a first conversation with Claude that "feels like your hundredth," and the time it gives for the transfer is under a minute. The feature behind these claims is memory import in Claude, presented at claude.com/import-memory.